`IZoomVideoSDKDelegate` is the callback interface of the Zoom Video SDK on Windows, and a class implementing it must define every pure virtual method. The Zoom plugin's session join example meets that rule by giving empty bodies to callbacks it has no use for, including the `onSessionLeave` overload that takes a leave reason.

```cpp
void onSessionLeave(ZoomVideoSDKSessionLeaveReason reason) override {}
void onSessionNeedPassword(IZoomVideoSDKPasswordHandler* handler) override {}
void onUserShareStatusChanged(IZoomVideoSDKShareHelper* helper, IZoomVideoSDKUser* user, IZoomVideoSDKShareAction* action) override {}
void onCommandReceived(IZoomVideoSDKUser* sender, const zchar_t* cmd) override {}
```

`onCloudRecordingStatus` is stubbed the same way.